**Using an in-house search server with Claude Desktop on 3P**

An organization with its own search server can make it the backend for the built-in web search in Claude Desktop on third-party (3P), in place of Brave, Tavily, or Exa. Authentication follows the server's needs: a headers helper script, named in `headersHelper`, prints the header that the server expects. This entry for `managedMcpServers` uses a macOS/Linux helper path:

```json
{
  "name": "Web search",
  "server": "websearch",
  "provider": "custom",
  "customUrl": "https://search.internal.example.com/v1/search",
  "headersHelper": "/opt/org/bin/search-headers",
  "toolPolicy": { "web_search": "allow" }
}
```

Two fields select the in-house server: `provider` set to `custom`, and `customUrl` set to its address.